Plugin and skill changes in Claude Tag apply to new Slack threads only, whether the change is an addition or a removal. Skills are reusable instructions for a tool or process, and a plugin is a packaged set of them. A thread that is already running keeps the set it began with. Start a fresh thread to pick up the change.